**I'm preparing an internal explainer on Claude task budgets and need one concrete trace. What balance is left after each request?**

Anthropic's security-audit example works well. It uses `task_budget: {type: "tokens", total: 100000}` and a single `bash` tool across three requests.

Request 1 spends 5,000 tokens on thinking and a tool call, leaving about 95,000. Request 2 spends 6,800, made up of a 2,800-token tool result and 4,000 generated tokens, leaving about 88,200. Request 3 spends 7,200, made up of a 1,200-token tool result and a 6,000-token report, leaving about 81,000. The total is 19,000.

Tell readers that these balances never appear in API responses, since only the model sees the countdown. The feature is in beta (header `task-budgets-2026-03-13`) on supported models such as `claude-opus-5-6`.